**How could I show, months from now, that our Access Transparency log wasn't rewritten in the meantime?**

Archive checkpoints yourself. A checkpoint is the signed statement that commits to every entry so far in the transparency log (beta), and your own dated copy is the strongest evidence available to you.

Use `--save FILE` with `axt-verify` to write out, verbatim, the checkpoint that a run verified. Store it somewhere you control, daily for example. On a later run, supply the archived file with `--from FILE`, which forces the log to prove that it still extends that checkpoint. Even months afterward, a consistency proof starting at the archived tree size has to lead to whichever checkpoint the log is serving then. If it does not, verification fails.